A shift supervisor has just had bad parts written up and received a link to the updated list of open cases. Before forwarding it, he wants to know who can already see it and what it reveals. The `ncr-writeup` skill of the Claude for Manufacturing plugin answers both questions in the lines it has Claude print after updating the Quality Register, the site's list of nonconformance reports. For the Fairview site the report reads:

"Updated **Fairview: Quality Register**, `<url>`. Private to you until you share it."

The sensitivity line follows: "Internal: it lists customer names and notification deadlines. Check who you share it with."

The register stays private to the supervisor until he shares it himself, and the skill says never to describe it as "shared" or "posted."